The per-project Claude figures in an e-learning startup's board report fall short of the headline number, and the developer has been covering the difference with a manual "adjustment" line.

The Usage and Cost Analytics API allows a proper reconciliation. For a report by project or project tag (beta, header `analytics-usage-cost-2026-08-24`), the total comes from the same request with its group-by values left out. A difference in the last few decimal places is rounding. For a larger one, check in this order:

1. The sum includes rows with no project or no tag value.
2. The report and the total have the same `data_refreshed_at` timestamp. If they differ, the data was refreshed between the requests, so send both again.
3. If they match, confirm that the code read every page.
4. If it did, send both requests again, because results can change between pages.